A user who wants Claude to take an app from first prompt through conversational refinement also needs ways to see progress. Following live build sessions and previewing each draft cover that, while project management in one place keeps track of everything made. Claude gains all of these abilities, including creating the app from a prompt, through the Caffeine connector listed in the Claude marketplace.